# Nesting Claude API spans inside an application trace (Ruby)

A trace in OpenTelemetry is a tree of spans, where each span records one operation and may contain others. An application that already traces its own work will usually want its Claude API calls to appear inside that tree, beneath the operation that caused them.

With the Anthropic Ruby SDK, the link comes from where the call is made. When the SDK is called from inside one of your spans, three levels result. Your span is outermost, the SDK span sits within it, and the API span sits within the SDK span.

In Ruby, the outer level is opened with `in_span` on one of your OpenTelemetry tracers. Suppose an operation named `summarize_issues` sends a session event:

```ruby
tracer.in_span("summarize_issues") do
  # ... send the session event ...
end
```

The call that belongs in that block is `client.beta.sessions.events.send_`. The name ends in an underscore, and the method is reached through the client's `beta` namespace.

Some Ruby code reaches the Claude API without the Anthropic SDK, either through raw HTTP or through another client. That code makes the connection by carrying trace context, the information that identifies the active span, in the request headers:

```ruby
OpenTelemetry::Trace::Propagation::TraceContext.text_map_propagator.inject(headers)
```

Here `headers` holds the headers of the outgoing request, and `inject` writes the active span's trace context into them. SDK callers therefore wrap the call in a span, while callers without the SDK inject the context themselves.